**Questions developers ask about Claude Models on Google Cloud (Anthropic managed)**

*Can I use Claude Code with my Google Cloud project?*
Yes. Claude Code works with a Google Cloud project through Claude Models on Google Cloud (Anthropic managed), the Anthropic-run Claude API for which Google Cloud handles access and billing.

*Which ready-made tools can a Messages API application use?*
The list includes bash, text editor, code execution, computer use, browser use, memory, tool search, web search and web fetch. Dynamic filtering is offered for web search and for web fetch, and web domain restrictions are supported. Three related items are beta: the advisor tool, memory tool helpers, and the browser and computer use SDK toolsets.

*What if I write my own tools?*
Custom tools are supported, including async ones. Forced, parallel and strict tool use are available, along with programmatic tool calling. Strict tool use belongs to structured outputs, which also has typed helpers. Custom and pre-built Agent Skills both work. The tool runner is beta.

*Is MCP available?*
The MCP connector and client-side MCP helpers are offered in beta. The connector, like the Files API, also works with Claude Managed Agents.

*How do I observe requests?*
OpenTelemetry is supported in two forms, API tracing and SDK tracing. SDK middleware is available too.

*What exists for refusals and safeguards?*
Classifier refusals and streaming refusals are supported. The beta features in this group are client-side fallback, server-side fallback, fallback credit, Enterprise Frontier Safeguards (including for customer traffic) and the Safety Cases API.

*Does every model support all of this?*
Check before assuming so. Each feature's page has an **Availability** section that shows the supporting models.